A hypertension researcher plans to compare average blood pressure reduction between a drug group and a control group. Before sitting down to estimate enrollment, she wants to know which numbers to have ready.

Her outcome is what the clinical-trial-protocol skill, in Anthropic's anthropics/healthcare GitHub repository, calls a continuous endpoint: a mean change or score change. For this type, Step 4 tells Claude to ask the user for three inputs. The first is the expected effect size, meaning the mean difference between groups, given as a number. The second is the expected standard deviation. The third is the study design, superiority or non-inferiority, with superiority as the default. Claude is to show values from similar trials for her to confirm or replace; the skill's examples are "5 mmHg reduction expected" and "Standard deviation typically 15 mmHg". Her answers feed `scripts/sample_size_calculator.py`.